**Five mistaken beliefs about adopting Claude Opus 5.6**

**"Pinning the model needs a dated ID."** No dated form exists. `claude-opus-5-6` is fixed, without a date suffix or a separate alias. It is the ID on the Claude API, Claude Platform on AWS, both the Anthropic managed and Google managed versions of Claude Models on Google Cloud, and Microsoft Foundry.

**"On Microsoft Foundry, the ID is all I need."** Foundry requires you to create a Claude Opus 5.6 deployment, and requests send that deployment's name as the model ID. The model is hosted only on Anthropic there. An Azure-hosted deployment of Claude Opus 5.5, 5 or 4.8, or of Claude Sonnet 5, 5.5 or 5.6, therefore sees its prompts processed in a different place after the switch.

**"My Amazon Bedrock geography prefix will transfer."** It might not. In `global.anthropic.claude-opus-5-6`, `global` lets AWS route requests worldwide. Confining requests to one geography takes that geography's prefix, so confirm beforehand which prefixes Claude Opus 5.6 takes.

**"The SDK I have installed includes the constant."** The model's constant comes with the latest version of your SDK. When that version is a new major release, a migration to API version `2026-10-21` goes with it.

**"Claude Sonnet 5.5 is recent, so its requests will pass unchanged."** Claude Opus 5.6 rejects the `between_tools` thinking type, so Sonnet 5.5 code that sends it must change. Other differences from Sonnet 5.5 include a data retention requirement, a lower default effort, and higher prices for both input and output.